Get Skill Version and Delete Skill Version are endpoints of the Claude API's beta Skills API that address one specific version of a skill. Both use the path `/v1/skills/{skill_id}/versions/{version}`, which carries two parameters: the skill's ID and the version. A GET on this path retrieves that version, and a DELETE on it deletes that version.

```
GET    /v1/skills/{skill_id}/versions/{version}
DELETE /v1/skills/{skill_id}/versions/{version}
```